**I want a Claude agent to clean a dataset first and then write a report from it, each with its own rubric. When do I submit the second job, and will the agent remember the first?**

A Managed Agents (beta) session runs one outcome, meaning one rubric-graded goal, at a time. Send the `user.define_outcome` event for the dataset, then wait for its terminal `span.outcome_evaluation_end`, with a `result` of `satisfied`, `max_iterations_reached`, `failed` or `interrupted`. Only then send the `user.define_outcome` for the report. A `needs_revision` result isn't terminal, so keep waiting.

The session retains its history across chained outcomes, so the dataset work is still there for the report. One caveat: a chained `user.define_outcome` gets a 400 while the session is at `requires_action` or `budget_reached`.